At least twelve months separate launch from the earliest possible retirement for the Opus model that Anthropic shipped on May 28, 2026. Anyone drawing up a migration calendar can count on no retirement occurring ahead of May 28, 2027, though the exact day is not fixed by that commitment. The model in question is Claude Opus 4.8, which still serves requests and is marked with the lifecycle status "Active (legacy)".